A film studio using a script-breakdown service keeps its own key and its own storage bucket, unlike the service's other clients. The engineer drawing up the studio's onboarding timeline isn't sure where that work belongs.

In Enterprise Frontier Safeguards (EFS) onboarding, it follows the approval step. The service first checks the studio's eligibility, then creates and marks its user profile, then waits for Anthropic's decision, which it reads from `programs.efs.status` through `GET /v1/user_profiles/{id}`. For a customer who holds their own key and bucket, setting up that bucket and key comes next.

The arrangement also affects routing later on. Requests for a customer who holds their own bucket go through that customer's linked workspace, with the user profile ID in the `anthropic-user-profile-id` header.